**Q: Why would it matter who removes old tool output, my code or Anthropic's servers? The model ends up with the same shorter history.**

On Claude models that run the preserved-thinking check, it matters. That check compares the conversation as you sent it. When your client trims earlier turns, the conversation as sent has changed, so the trim counts as an edit and later thinking blocks become invalid.

The Claude API's server-side options don't count as edits under the check. These are context editing (clearing old tool uses or thinking) and compaction (summarize and continue), and they are the safe way to clear history on those models. Anthropic's Preserved thinking page says which models run the check. Clearing passes still rewrite the prompt cache, so keep them infrequent.